**A mentoring conversation about a stalled EFS setup**

Priya was new to Enterprise Frontier Safeguards (EFS), the beta feature her team was adopting on Claude Models on Google Cloud (Anthropic managed). She asked Tomas to look at her screen.

"I clicked a bookmarked Claude Console link, and nothing looks like our project," she said.

Tomas explained that a Claude Console link opens in whichever Anthropic organization the browser is signed in to. He had her open **Settings** > **Organization**, where no **Google Cloud project number** row appeared. "That probably means another organization," he said. They went to `console.cloud.google.com/agent-platform/claude-platform`, selected the project, chose **Anthropic managed** and clicked **Open Claude Console**. The row now showed the project's number. Tomas noted that the number, not the project ID, is the value to match.

Priya wanted to turn EFS on in the Default Workspace for the internal code assistant only. Tomas gave two objections. The Default Workspace can't use EFS, and in a workspace where EFS is on, it applies to every request to every model. The assistant needed its own workspace, apart from the traffic that was to stay outside EFS.

"Then what is the order?" she asked.

"Plan first, because some choices can't be undone," he said. "After that, add the storage bucket and encryption key, turn on EFS for the workspace, and check the setup."

Her last question was about budget. Tomas said that Anthropic doesn't charge for EFS, but the cloud provider bills for storage, reads, writes, key operations and any applicable network transfer. Because Anthropic reads and writes the Google Cloud Storage bucket from its own regions, transfer costs can be affected, so they settled the bucket's cloud account and region before starting.